`claude ultrareview` in Claude Code has no way to pick up an earlier run. If the subcommand exits before the findings of the ultrareview (a research preview cloud code review) arrive, those findings never reach your terminal, although the review may still be running in the cloud. Running the subcommand a second time starts a new review, and that new review uses a free run or bills as usage credits.